Tomás builds features from specifications that live in Google Drive. His routine is to copy paragraphs out of a design document, paste them into his coding assistant, finish the work, and then update the Jira ticket by hand.

The Model Context Protocol (MCP) removes that copying. MCP is an open standard for connecting AI tools to external data sources, and Claude Code, Anthropic's agentic coding tool, supports it. Through MCP, Claude Code can read the design docs in Google Drive itself, update tickets in Jira, and pull data from Slack. It can also use custom tooling, so an internal tool that Tomás's team built is reachable in the same way. To begin, he follows the MCP quickstart for Claude Code, which connects a first MCP server end to end.